**File checkpointing across several prompts**

File checkpointing in the Claude Agent SDK creates one checkpoint for each prompt that starts a turn, and rewinding restores tracked files to their content at that point. A later prompt's checkpoint therefore includes the work of the prompts before it. If your first prompt refactors a file and your second adds tests, passing the second prompt's UUID to `rewindFiles()` (TypeScript) or `rewind_files()` (Python) keeps the refactor and undoes the tests. Rewinding to the first prompt's UUID returns the tracked files to their original state.